"Anthropic API fundamentals" is a course kept in Anthropic's GitHub repository anthropics/courses, in the folder `anthropic_api_fundamentals`. It takes the form of a series of notebook tutorials, and its subject is the essentials of working with Claude models and the Anthropic SDK. The repository's README lists five courses and suggests completing them in order, with "Anthropic API fundamentals" in first place, ahead of the "Prompt engineering interactive tutorial".